# Decision guide: which identifier to read from a Bedrock memory store

The Anthropic Terraform provider's data source `anthropic_beta_bedrock_memory_store` reads a memory store, meaning a named container for agent memories, on Amazon Bedrock. It exposes several IDs and ARNs, and each one identifies something different.

**You need the store's ID.** Read `id`. It is the same `memstore_...` value that the required `memory_store_id` argument takes.

**You need the store's ARN.** Read `resource_arn`. It belongs to the memory store and is not an IAM role's ARN. The value never changes, but allow for null, which is what a store created without an ARN returns.

**You need the IAM role that created the store.** Look under `created_by`, the attribute describing the creating caller. `created_by.role_actor.arn` is the role's ARN, and `created_by.role_actor.role_id` is its unique ID.

**You need the IAM user that created the store.** `created_by.iam_user_actor` offers `arn` and `iam_user_id`. The ARN is the one the user had at the time of the request. A rename alters an IAM user's ARN but not its ID, so `iam_user_id` is the field that still matches after the user is renamed.

**You need the person who created the store.** `created_by.person_actor` has no ARN. It gives `issuer`, the person's identity provider, and `subject`, the person's subject at that provider.

**You need the root user.** `created_by.root_user_actor` has one field, `arn`, which is the root user's ARN.

Before reading any creator field, remember that `created_by` is null when no creator was recorded.